**Layout of the built-in help template in plugin-dev's documentation-patterns reference**

The built-in help template in `documentation-patterns.md`, from the command-development skill of Anthropic's plugin-dev plugin, divides a Claude Code slash command's help text into USAGE, SUBCOMMANDS and EXAMPLES. Each subcommand is listed with its argument, where it takes one, and a one-line description. A final pointer sends users to `/command [subcommand] --help` for detail on a single subcommand. In the YAML frontmatter, the template declares `argument-hint: [subcommand] [args]`.

```markdown
  SUBCOMMANDS:
    init [name]       Initialize new configuration
    deploy [env]      Deploy to environment
    status            Show current status
    rollback          Rollback last deployment
    help              Show this help
```